**Where's Bypass permissions in the Claude app? I've looked in both my cloud session and my Remote Control one and can't find it.**

It isn't there. The Claude app for iOS and Android doesn't let you select Bypass permissions for either kind of Claude Code session.

The permission modes you can pick depend on where the session runs:

- **Cloud sessions**, which run on cloud infrastructure, offer Accept edits, Plan, and Auto.
- **Remote Control sessions**, which run on your own computer while you steer from the phone, offer Manual, Accept edits, Plan, and Auto.

Manual is the one difference between the two lists. Auto has its own availability conditions, including whether the model supports it.